**Choosing how to prepare visual input when you need coordinates from Claude**

Preparation for the Claude API differs by input type. These cases apply whenever code consumes pixel positions such as bounding boxes or click points.

**Ordinary images.** Prefer resizing before you send. Compute the size Claude would reduce the image to, the largest aspect-preserving size within the model's long-edge and visual-token limits, and submit the image at that size. The coordinates then apply as they are to what you sent, and you scale them only to annotate the original. This is the most reliable option.

**Screenshots for computer use or browser use.** Behavior depends on the tool version. With `computer_toolset_20260801` or `browser_toolset_20260801`, a screenshot that exceeds the limits is rejected when you return it as a `tool_result`; no resize takes place. Earlier computer tool versions downscale it like any other image. The practice is the same for all of them: shrink the screenshot first, then scale Claude's coordinates back to your screen.

**PDFs.** Pages of a PDF are rasterized, meaning converted to pixels, on the server at sizes outside your control. Without a known size, coordinates can't be reliably mapped back. Render the pages to images yourself and treat them as ordinary images.

**The prompt, in every case.** Ask for absolute pixel coordinates. Claude models on both image tiers (Claude 4.7 and later, and all others) do poorly with normalized scales such as 0 to 1000. When a downstream system expects normalized values, request pixels and do the division in your own code.